**Q: Claude Code ran a command that printed my API token in the terminal. The saved conversation is encrypted, right?**

No. Claude Code does not encrypt transcripts or history at rest, and your operating system's file permissions are the only protection on those files. A transcript is the saved record of a session, stored as plaintext at this path:

```text
~/.claude/projects/<project>/<session>.jsonl
```

When a command prints a credential during a session, that value is written to the session's transcript. The same thing happens when one of Claude's tools reads a `.env` file: the values it read are written to the `.jsonl` file. So assume the token you saw printed is now readable in that transcript by any account whose file permissions allow access to it.